**We want our research agent to skip a couple of low-quality sites and cap how much page content it pulls in. Where's that configured in Claude Managed Agents?**

On the agent's toolset, one time. In Claude Managed Agents (beta), the agent toolset has a `configs` array, and its `web_search` and `web_fetch` entries carry the web settings. Four fields are accepted, the same ones you know from the Messages API: `allowed_domains`, `blocked_domains`, `max_content_tokens` and `user_location`. For your case, look at `blocked_domains` and `max_content_tokens`.

Unlike a Messages API loop, you do not repeat these settings with every request. Three other Messages API fields, `max_uses`, `citations` and `cache_control`, are not available in Managed Agents and cannot be set on those entries.